**Checklist: moving a self-hosted Claude Managed Agents server off the `anthropic` provider**

The `anthropic` inference provider sends a self-hosted Claude Managed Agents server's model calls to the Claude API. Some behavior changes when another provider takes over, often with no error. Work through these items before the switch.

1. **Find agents that pin a region.** An agent pins the region where inference runs with `inference_geo`. After the move, such agents continue to run and continue to display their region, but the server disregards it and gives no warning. Confirm that the new provider runs in the pinned region.

2. **Stop sending the region field.** Every provider other than `anthropic` causes the server to refuse requests that set `inference_geo`. Search client code for all spellings: `inferenceGeo` in Java and PHP, and `InferenceGeo` in C# and Go.

3. **Delete `inference.model_fallback`.** This setting, when `false`, stops another Claude model from answering requests that a safety classifier declines. Only `anthropic` accepts it, so remove it first. On the new provider, a declined request ends the turn with a refusal.

4. **Review fast mode agents.** If the server no longer accepts fast mode for a model after the switch, existing agents drop to standard speed without an error. Saving an agent that requests fast mode for an unaccepted model fails with `fast speed not supported for model`.

5. **Replace unsupported web tools.** Where the new provider or gateway format lacks `web_search` or `web_fetch`, agents run without the tool even though their definitions still list it, and nothing is raised. A custom tool or an MCP server restores web access.